A buyer's security questionnaire reaches a vendor whose Claude-based tool drafts responses to procurement bids. One line asks what safety data actually consists of and where it ends up, and the developer has to fill it in precisely.

Under Enterprise Frontier Safeguards (EFS), whose offering to customers is in beta on Claude Platform, the data has a name: Sealed Safety Data. It consists of encrypted copies of prompts and responses. For a customer on EFS, Sealed Safety Data travels with related metadata to a bucket, and the holder of that bucket is either the vendor or the customer.

The developer can answer the line in two parts. The content is encrypted prompt and response copies plus related metadata. The destination is the vendor's bucket or the buyer's own. Anthropic recommends that the vendor hold the key and bucket unless a customer needs its own.